Does an organization have to ship a whole file to its AI security server before label information shows up? In Inference hooks for Claude Enterprise, where file checks are in beta, it doesn't. Anthropic itself looks in the bytes of the upload, so the label answer in a file frame doesn't depend on whether **Send file content** is enabled. The read applies to four kinds of file (PDF, PowerPoint, Excel, and Word), and what it looks for are Microsoft Purview Information Protection labels.